# How to end a user's access in a Claude for government organization

Organization owners remove a person's access from the **Users** page of the organization admin portal, where each member appears on a card with a **…** menu. Part of the work happens outside Claude, and the order matters.

1. **Start at your identity provider.** End the person's sign-in there before you change anything in the portal.
2. **Deactivate the account.** Find the person on the **Users** page, open the **…** menu on their card and select **Deactivate**. If the menu says **Managed by your identity provider**, do the deactivation in your directory instead.
3. **Update the directory.** When your directory lists this person, deactivate or remove the entry. An entry that stays active under the same email address can give them access again.
4. **Revoke admin API keys.** Work out which admin API keys the person could have seen and revoke them.

## What step 2 does

Selecting **Deactivate** has three effects on the account. It is signed out everywhere, sign-in to it is refused, and the seat it held is released.

## Why step 4 is separate

Deactivation acts on the account and leaves keys alone. An admin API key that the departing user could have seen goes on working after the account is closed, and it stops only when you revoke it. An owner who finishes after step 2 has blocked the person's sign-in while a working key may still be known to them.